`toolRunner.streaming()` yields one `StreamResponse` for every turn of a tool-using exchange with Claude in the Anthropic Java SDK. The tool runner, which executes tools on the application's behalf, keeps doing so in this mode. One caution applies: a tool call whose input is invalid JSON still gets executed, so validation has to happen inside the tool. A call that `max_tokens` cut off is skipped.

```java
toolRunner.streaming() // one StreamResponse per turn; tools still run
```